Teachers on a language-learning site can press a button that generates exercises for a whole course, and the founder wants each press to cost $5 at most. His first idea is to attach a limit once the job is visibly large.

Claude Managed Agents (beta) has session budgets for this, but the timing in his plan doesn't work. A budget is set when the session is created and can't be added to an existing session. It caps the session's spend, including dynamic workflow runs, in which the agent spreads work over many agents in separate threads. The button handler should therefore create each session with its budget already in place.

The unit matters. `max_list_cost.amount` is in cents, so $5 is `"500"`. Likewise `"25000"` means $250.00, not $25,000. When a session reaches its budget, its runs pause.